Run it, ask about it, leave it to the server, or throw: these are a C# client's options for an unanswered custom tool call in Claude Managed Agents (beta). They correspond to the permissions `"allow"`, `"ask"`, `"deny"` and any other value, where a null permission counts as other and the tool stays unexecuted. The call arrives as a `BetaManagedAgentsAgentCustomToolUseEvent`. `Run` executes the tool and sends its result, `Approve` decides, `Confirm` sends the decision, and `approved` keeps allowed calls until the server echoes the confirmation.

```csharp
string? permission = e.EvaluatedPermission?.Raw();
switch (permission)
{
    case "allow":
        await Run(call);
        break;
    case "ask":
        bool allowed = Approve(call.Name, call.Input);
        if (allowed) approved[call.ID] = call;
        await Confirm(call.ID, allowed);
        break;
    case "deny":
        break; // the server answers
    default:
        throw new InvalidOperationException($"Not running {call.ID}: its permission is '{permission}'");
}
```